**Where to start when the goal is a cheaper Claude app**

To lower cost while an eval holds quality steady, check caching health first and audit the prompt second. Next comes a staircase walk over model × effort, after which the model is frozen and the prompt is climbed on it. A down-left re-probe follows, and a registered joint confirm closes the sequence. Adoption gates are registered in advance, and stopping follows cost-specific rules. This is the cost hill-climb within `/claude-api hillclimb`, which applies when cost reduction is the objective, not merely when the loop has a budget.